Schema complexity limits for structured outputs and strict tool use are higher on Claude Opus 5.6 than on Claude 5.5 and earlier models. The number of strict tools (tools marked `strict: true`) allowed in one request rises from 20 to 256. The limits on optional parameters and on union-type parameters don't apply on Claude Opus 5.6. The remaining JSON Schema limitations stay in force.